Shoppers at a camera retailer combine search conditions freely: "mirrorless and (under budget or refurbished)". The search tool models this as a filter that holds more filters, and the developer wants Claude to run dozens of such searches from one script.

Programmatic tool calling fits the job, because Claude's code calls the tool inside a code execution container (version `code_execution_20260120` or later). It rejects an `input_schema` with a recursive `$ref`, though, with a 400 error containing `Circular $ref detected`. One fix is to replace the self-referencing property with a plain object and explain the expected shape in its `description`:

```json
"filter": {
  "type": "object",
  "description": "Either {field, value} or {op: 'and' or 'or', filters: [more filters of this shape]}"
}
```

The cycle is gone, so the tool can list `code_execution_20260120` in `allowed_callers`.